`container` and `fallbacks` each have a repetition rule on a Claude API message thread (beta). The API doesn't store the container `id`, so `container` goes on every request that uses it, and the `skills` inside it keep the create request's values; changed skills return a 400 `thread_fingerprint_mismatch`. The `fallbacks` field, used for server-side fallback, is sent either on all requests of the thread or on none of them, never on only some turns.